**Q: Our team is debating whether to standardize on Claude Cowork or on Claude in Microsoft 365. We figure it has to be one or the other. Which wins?**

You don't have to choose, because most real work uses both. A common pattern has Cowork build the first draft of a deck, after which you open it in PowerPoint and refine it with Claude right in the slide. For numbers, Cowork pulls the data into a model, and you open that model in Excel and ask Claude to investigate an outlier you spotted. The handoff between Cowork and the Microsoft 365 add-in is clean, since you are dealing with the same file on both sides.